**When pings escape the egress mode of self-hosted Claude Managed Agents**

Data can ride out of a sandbox pod inside a ping, to any destination, regardless of which `egress.mode` a self-hosted Claude Managed Agents install on Kubernetes uses. Even `closed`, the narrowest mode, leaves this route open on an affected cluster. The cause lies in the cluster's network plugin: some plugins don't hold pings to network policies. An example of a plugin with this behavior is kube-router, as used in k3s.